Priya builds a support console where engineers ask questions about a very large reference text. Testers report the same complaint: they press Enter and then stare at an empty answer box for many seconds. They had spent several seconds typing before that, and the app did nothing with that time.

Speculative prompt caching, a pattern in the Claude Cookbook (published May 15, 2025), targets this wait. It lowers time-to-first-token (TTFT), the delay before the first piece of Claude's reply appears, by warming the prompt cache while the person is still composing the question. The cache is created in parallel with the typing, so the creation time is effectively hidden from the user. When the question is submitted, the Claude API uses the warm cache to generate the response.